**Open filesystem, isolated network, GitHub and npm pre-allowed in Claude Code**

Suppose a trusted workload in Claude Code needs free access to files on the host, along with GitHub and npm over the network. The sandbox can keep isolating the network, pre-allow those two services, and skip file restrictions. The cost is that commands gain write access to everything the user can write, which rules the setup out for untrusted work. List the domains in `allowedDomains`, and in user or managed settings set `sandbox.filesystem.disabled` to `true`:

```json
{"sandbox": {"enabled": true, "filesystem": {"disabled": true}, "network": {"allowedDomains": ["github.com", "*.npmjs.org"]}}}
```